The `Data` field of `anthropic.Base64PDFSourceParam` holds a PDF as a base64 string. In the Anthropic Go SDK this is how a local PDF reaches Claude: `base64.StdEncoding.EncodeToString` converts the raw bytes, `anthropic.NewDocumentBlock` wraps the source struct, and `anthropic.NewUserMessage` combines the document block with a text block carrying the instruction. Here `pdfBytes` contains the file's contents.

```go
b64 := base64.StdEncoding.EncodeToString(pdfBytes)

msg := anthropic.NewUserMessage(
    anthropic.NewDocumentBlock(anthropic.Base64PDFSourceParam{Data: b64}),
    anthropic.NewTextBlock("Summarize this document"),
)
```